**Something's odd: my conversation should be around 70k tokens, yet Claude's token counter returned `input_tokens: 25000`. Is it undercounting?**

If your request included `context_management`, the count is correct and you're reading the size after editing. For token counting requests that use the Claude API's context editing beta (header `context-management-2025-06-27`), the top-level `input_tokens` is the final count once the edits have been applied. The count before any clearing lives one level down, at `context_management.original_input_tokens`:

```json
{
  "input_tokens": 25000,
  "context_management": {
    "original_input_tokens": 70000
  }
}
```

Your 70,000 figure is the nested value, and 25,000 is what remains after clearing. Read the nested field for the unedited size and the top-level field for the edited one.